Dmitri reviews a pull request for an async Rust web server. Inside every request handler, the new code sets up the Anthropic Rust SDK by calling the builder's `build` method, and the server relies on a saved login instead of an API key. He wants to know whether that call can hold up the thread.

It can, because `build` reads credential profiles with blocking I/O, meaning the calling thread waits until the read is done. Profiles come into play during the credential search, which runs when neither `ANTHROPIC_API_KEY` nor `ANTHROPIC_AUTH_TOKEN` is set. The search looks at the profile named by `ANTHROPIC_PROFILE`, then a workload identity, then the active profile.

Dmitri asks the author to move the `build` call to server startup, where a blocking read delays no visitor. Startup is also a convenient place to handle `ConfigError::Credentials`, returned when the `ANTHROPIC_PROFILE` profile cannot be used.